**Our batch jobs on Claude Opus 5 use the `output-300k-2026-03-24` header. Switching them to Claude Fable 5 keeps that, right?**

No. Claude Fable 5 is not among the models that support that beta header. Its max output is 128K tokens, which is the limit on the synchronous Messages API.

The header raises output to as much as 300k tokens on the Message Batches API, and it applies to these models:

- Claude Opus 5.5, Opus 5, Opus 4.8, Opus 4.7 and Opus 4.6
- Claude Sonnet 5.5, Sonnet 5 and Sonnet 4.6
- Claude Haiku 5.5

For jobs that need responses longer than 128K tokens, stay on Opus 5 or pick another model from this list, and keep in mind that the feature is in beta.